**An export that takes two minutes**

Mateo's floor-plan MCP App can render a detailed export, which often runs for two minutes. When Claude triggers it, the call ends in an error even though the file eventually appears.

The export is an app tool, registered in the view (the app's rendered UI in Claude). An app tool has 45 seconds to respond, not counting the time the user takes to approve it. After that, Claude receives an error result saying that the view didn't respond and that the action might have happened.

For work that can outlast the limit, the tool should start the work and return immediately, with a second tool that reports the outcome. Mateo makes `start_export` return the text "Export started" at once, and registers `get_export_status` for the result. App tools aren't available in every organization or conversation.